**Commits or reviewer replies that you didn't see first**

Finding new commits on your pull request, or an answer to a reviewer that you never read, is expected in Claude Code under certain conditions: the session is in auto mode, or your rules or the sandbox permit the command involved. Asking Claude to check with you first is the way to change that. The behavior comes from a watch, Claude's ongoing follow-up on the pull request, which `/ship` or `/steward` starts.